**Q: My script assumes the marketplace validation call throws an HTTP error when the GitHub repo doesn't exist or is private. Is that safe?**

No, that assumption will miss those cases. The Validate Plugin Marketplace Repository endpoint of the Plugins API (`POST /v1/organizations/plugin_marketplaces/validate_repository`) does not refuse a request when the repository is missing, when it is private, or when the branch or commit you named isn't there. It reports the problem instead: you receive a normal validation report with `valid: false`.

Have your script read the `valid` field from the response body instead of relying on the HTTP status alone. The Plugins API is offered to Claude Enterprise organizations only, and not to those with HIPAA readiness enabled.